Standard users on a Mac may be asked for an administrator's name and password before a Claude Desktop update installs. In third-party (3P) deployments, one cause is how the app was first installed: from an earlier `.pkg`, or into `/Applications` from the `.dmg`. The fix for that cause is to deploy, over the existing app, the `.pkg` of Claude Desktop 7.37095.0 or later. Two other causes remain after that fix: a Mac shared by several people, and a bootstrap server or admin console configuration that the app hasn't yet downloaded for that user.